An engineering manager is planning next quarter's work for a team that ships both a sign-in service and a Model Context Protocol (MCP) client over HTTP. One backlog item, having the service identify itself in its redirects, is marked as merely recommended, and he considers postponing it.

In the MCP authorization specification (version 2026-07-28), authorization servers SHOULD include the `iss` (issuer) parameter in authorization responses. A future revision is expected to upgrade that from SHOULD to MUST, and implementers are encouraged to emit and validate `iss` now to ease the transition.

The client should not get ahead of the change by refusing every response without `iss`. Until that revision defines the upgrade path, rejection stays keyed on the metadata field `authorization_response_iss_parameter_supported`: the client rejects a missing `iss` when the field is `true`, and proceeds when it is `false` or absent.